**Q: Precedent deals are a required part of every valuation the initiating-coverage skill produces, aren't they?**

They aren't. Precedent transactions analysis, which values a company from the multiples paid in past acquisitions, is Step 4 of the Task 3 valuation workflow in the initiating-coverage skill (equity-research plugin, anthropics/financial-services), and that step is labeled optional. Its note reads: "Only if M&A is relevant for this sector/company." When mergers and acquisitions are not relevant to the sector or the company, Claude leaves the step out. The workflow's quality checklist still asks for at least two valuation methods, with discounted cash flow (DCF) analysis and trading comparables as the minimum.